**Q: We've got a handful of scientists who are really comfortable with AI and a lot more who've barely touched it. Is there a recommended way to get the first group helping the second?**

Peer learning and mentorship is the approach that Anthropic's Enterprise AI Transformation Guide for Life Sciences suggests considering. The idea is to pair experienced AI users with colleagues who are just starting out. The guide names three formats for those pairings: regular check-ins, shadowing in real workflows, and problem-solving sessions. It offers this in Step 3, "Scale impact," as one way to build AI capability across roles, alongside hackathons and certification programs.